**In a read-only Claude Docs doc I tab to a link and press Enter, expecting the site to load, but I just get the address. How do I visit it?**

One more key press opens it. In a doc you can only view, Return (Enter on Windows) on a link to a website shows its address along with buttons to open or copy it. Press Return on "Open link," and the website opens in a new tab. If focus is on "Full URL" instead, press the Right arrow once to reach "Open link," then press Return.